When Claude works in Chrome, the tabs it opens are gathered in their own differently colored group, which keeps them visually apart from the user's personal browsing. The Claude in Chrome extension does this through the `tabGroups` permission. Opening tabs, closing them, and moving between them during a task is covered by a separate permission, `tabs`. Users grant both in order to install and use the extension.